A tool call that arrives as ordinary text, or a needed tool call that never arrives, can trace back to one request setting on the Claude Messages API. Both are known quality risks when a model such as Claude Haiku 5.5 or Claude Opus 5 runs with no thinking. The field to inspect is `thinking.type`: a value of `"disabled"` on those models means no reasoning happens at any point in the turn. The troubleshooting page for turning off thinking in the Claude Platform documentation lists the fixes.